**Q: To speed up swap repricing in TRES Finance, I figured I could put all the inflow IDs into `setBatchManualFiatValue` and have each keep its own calculated value. Does it work that way?**

It doesn't. `setBatchManualFiatValue` takes `ids`, a list, and a single `newUnitValue`, a Float, and it computes `newUnitValue * amount`. One per-unit price therefore applies to everything in the batch, so it should only be used when all subtransactions in the batch should have the same unit price. The `tres-asc845-swap-reprice-skill` in the TRES Finance plugin for Claude Code says that, if the batch mutation is preferred for speed, inflows (the received legs of swaps) should be grouped by asset where a uniform per-unit price applies. The skill's standard path runs `setManualFiatValue` on one subtransaction at a time.